**Standard shell and file tools, ready-made**

A team maintaining a static-site generator wants an agent to fix broken links across its repository. They use Claude Managed Agents (beta) with a self-hosted sandbox environment, and one developer has started writing her own functions in Go for running commands, opening files and searching text.

The SDK already ships those implementations. The agent toolset function takes an `AgentToolContext`, the execution context that defines the working directory and path policy for tool calls, and returns six standard tools: `bash`, `read`, `write`, `edit`, `glob` and `grep`.

| SDK | Call |
| --- | --- |
| Python | `beta_agent_toolset_20260401(env)` |
| TypeScript | `betaAgentToolset20260401(ctx)` |
| Go | `agenttoolset.BetaAgentToolset20260401(env)` |

In each call, the argument is the `AgentToolContext`. She can drop her hand-written versions and pass the returned list as `Tools` to the session tool runner, `client.Beta.Sessions.Events.NewToolRunner()`, which runs tool calls for a single session.